**For CVP Red Team Access, is it enough to put security keys on the workspace logins?**

Workspace logins are only one of five areas. For Red Team Access in Anthropic's Cyber Verification Program (CVP), phishing-resistant multi-factor authentication (MFA) must, from the time of access, protect:

1. all accounts that can sign in to the Granted Workspace or hold credentials for it
2. Approved Users' accounts at your identity provider
3. AWS, Google Cloud, or Azure identities that can call the model
4. administrative access to anything that issues or stores model credentials
5. any virtual desktop or enclave used to meet these requirements

FIDO2/WebAuthn security keys, passkeys, and smartcards/PIV qualify. SMS, voice, emailed codes, authenticator-app codes, and push approvals do not. Email magic-link sign-in must be disabled.